`/hooks` is the Claude Code command for browsing configured hooks, the user-defined actions that run at set points in Claude Code's lifecycle. Typed at the Claude Code prompt, it shows the hooks grouped by event, so a `Notification` hook appears under `Notification`. If you edit a settings file directly while Claude Code is running, the file watcher normally picks up the hook changes automatically.

```
/hooks
```